**Q: We generate Claude API tool names from Python module paths, like `billing.invoices.fetch`. Any reason that won't fly?**

The dots are the problem. A user-defined tool's `name` has to match the regex `^[a-zA-Z0-9_-]{1,128}$`, which permits letters, digits, underscores and hyphens, from 1 to 128 characters. Dots and spaces fall outside that pattern, so convert the path to something like `billing_invoices_fetch` and check the length of deeply nested paths.

The generated definition also needs a `description` (plain text on what the tool does, when to use it and how it behaves) and an `input_schema` (a JSON Schema object for the parameters). An `input_examples` array is optional. Place the finished definition in the request's top-level `tools` parameter:

```json
{
  "name": "billing_invoices_fetch",
  "description": "Fetch one invoice by its number",
  "input_schema": {
    "type": "object",
    "properties": {
      "invoice_number": {"type": "string", "description": "The invoice number"}
    },
    "required": ["invoice_number"]
  }
}
```